**Q: My code has a branch for `file_unchanged` when Claude reads the same file twice, and it stopped compiling after an Agent SDK upgrade. What replaced it?**

Nothing replaced it, so you can delete the branch. Version 0.3.317 of the Claude Agent SDK for TypeScript removed the `file_unchanged` variant of `FileReadOutput` in `sdk-tools.d.ts`. From that release, a repeated Read returns the file content.

The same version made another change to file reading, this time to `readFile()`. Its utf-8 answers gained a `lossy` field, which is `true` when decoding replaced bytes that are not valid UTF-8. Check `lossy` before you treat the returned text as an exact copy of the file, since a `true` value means some of the original bytes were replaced.